The certificate and token check for a Claude Enterprise MCP tunnel, known as "check each tunnel," doesn't have to be repeated for a tunnel that failed it. More than one step of the compromise response can send you to the check, and afterward you go back to the step that sent you. A tunnel that has already failed needs no second check.